Marisol, a paralegal, has been asked to verify the authorities cited in a brief. She would like something already built for that job, which she can test before loading her own files and then pass to the two lawyers she supports.

Ready-made legal artifacts, presented in Anthropic's on-demand webinar "How legal teams can get started with Claude," fit that request. An artifact here is an interactive tool built for a specific task, and the examples Anthropic gives are playbook review and a citation check. Anthropic describes these artifacts as a way to get a team started quickly.

The sequence is short. Marisol opens the artifact made for her task, tries the built-in example, then adds her own documents and shares the artifact with colleagues.